The `source` of a `document` block in a `user_message` initial event has four forms on the Anthropic Terraform provider's `anthropic_beta_deployment` resource. `base64` takes base64-encoded `data` and a `media_type` MIME type such as "application/pdf". `file` takes the `file_id` of a previously uploaded file, `text` takes plain text content in `data`, and `url` takes the URL of the document to fetch.

```terraform
source = { base64 = { data = "...", media_type = "application/pdf" } }
source = { file = { file_id = "..." } }
source = { text = { data = "..." } }
source = { url = { url = "..." } }
```